**Pull request description: values files for a Kubernetes rollback**

**Summary.** This change prepares the Helm values files for redeploying the previous release of self-hosted Claude Managed Agents. Our target is 0.17.0.

**Change 1: server memory in the old server values file.** `server.resources.limits.memory` now matches the limit that we run today. That limit is `6Gi`, because we never altered it. The old chart's limit is 4 GiB, and under it a session with a thread larger than 512 MiB ends permanently. This edit has to be in place before any other part of the Kubernetes redeploy.

**Change 2: idle cleanup off.** Idle cleanup deletes a session's `/workspace` files once the session has been idle for a set time. On 0.17.x or earlier, and after any restore, it can delete files that are still needed. We plan a redeploy, but a redeploy can end in a database restore, so cleanup goes off for either method.

- The `dispatcher.retentionDays` values from the new sandbox values files are written down in the rollback ticket.
- The setting is now `0` in each old file and each new file that sets it, so cleanup stays off whichever release starts.
- One environment's files never set `dispatcher.retentionDays`, and this change leaves them untouched.

**Note for reviewers: Argo CD.** Automated sync must be turned off before the redeploy begins. If it stays on, it can undo our changes and restart the components that we stop. We will leave it off until two conditions hold: everything runs again, and the source that Argo CD tracks matches what we deployed.